While building an assistant for a public library's interlibrary loans, a developer repeats the same retry option at every call site and keeps forgetting one.

The TypeScript reference custom tool loop for Claude Managed Agents (beta namespace of `@anthropic-ai/sdk`, version 1.19.0 or later) sets the option once. It derives a sessions client with `maxRetries: 10` and makes all four of its calls through that object:

```typescript
const sessions = client.withOptions({ maxRetries: 10 }).beta.sessions;

await sessions.events.send(session.id, { events: [event] }, { signal });
const stream = await sessions.events.stream(session.id);
for await (const past of sessions.events.list(session.id)) console.log(past.type);
const { status } = await sessions.retrieve(session.id);
```

Here `client` is an `Anthropic` instance, `session` is the existing session, `event` is one event to deliver, and `signal` is an `AbortSignal`. `send` delivers approvals and tool results, `stream` follows live events, `list` reads the history, and `retrieve` reveals whether the session is terminated.